**Review comments on a Claude Enterprise offboarding script**

The change below, written with the Python SDK, collects the member IDs that a later step removes from a Claude Enterprise organization through the Admin API.

```python
client = anthropic.Anthropic()

users = client.organization.users.list(email="departing@example.com")
ids_to_remove = [user.id for user in users]

if not ids_to_remove:
    print("nothing to do")
```

**Comment 1: the overall shape is right.** Offboarding starts with a lookup by email and ends with `DELETE /v1/organizations/users/{user_id}`, using the `id` from the response. Removal returns the person's seat, if any, to the pool. Members holding administrative roles are an exception, since the API cannot remove them.

**Comment 2: an empty result is not "nothing to do".** Someone who was invited but never joined is not a member, so the lookup finds no one. That branch should list the organization's invites and withdraw the person's `pending` invite.

**Comment 3: show who matched.** The email filter tolerates variants of the same address. Print `user.email` and `user.role` beside `user.id` so an operator can confirm the person before anything is deleted.

**Comment 4: do not reuse the delete step for lost devices.** The description suggests running this script when a phone is stolen. The lookup carries over, but the call does not. A lost device is handled with `POST /v1/organizations/users/{user_id}/sign_out` (in beta), which signs the member out everywhere without removing them, and it comes only after the person is signed out of the identity provider or disabled there. That path needs its own error handling: resend on 503 until the response is 200, and report a 400 carrying `cannot_sign_out_primary_owner` to the operator.